Prorated charges and applied balances are the most common reasons an invoice for a web-purchased Claude Pro, Max, or Ultra plan differs from the plan price. A prorated charge results from changing plans in the middle of a billing cycle. A credit or applied balance, meaning credit already on the account that paid towards the invoice, lowers the amount due. Each is shown as its own line on the invoice.